A data engineer is considering an open-source library written by strangers and wants to check it for vulnerabilities first. He has cloned the repository and wonders whether scanning it is as safe as scanning his own code.

The Claude Security plugin for Claude Code adds no isolation of its own. Scans and fixes run in his session under his permissions, so the directory's `.git/config`, its `.claude/` settings and hooks, and its `CLAUDE.md` all apply exactly as in any other session.

That arrangement suits code he controls, where the question is which bugs are in the code rather than whether the code is trying something. For a repository he does not trust, such as a third-party dependency or an unfamiliar repository, Anthropic suggests running the whole session inside sandbox-runtime, found at https://github.com/anthropic-experimental/sandbox-runtime.